**Handing your application's access token to an MCP server in Python**

Once a Python application has completed an OAuth flow on its own and holds the result in `access_token`, it can pass that token to a Model Context Protocol (MCP) server so that an agent can use the server's external tools. The token is formatted as `Bearer` plus the value under the `Authorization` key, and `mcp__oauth-api__*` permits every tool from the `oauth-api` server. In the Claude Agent SDK for Python, both settings belong to `ClaudeAgentOptions`.

```python
ClaudeAgentOptions(
    mcp_servers={"oauth-api": {
        "type": "http",
        "url": "https://api.example.com/mcp",
        "headers": {"Authorization": f"Bearer {access_token}"},
    }},
    allowed_tools=["mcp__oauth-api__*"],
)
```